**Where to learn MCP sampling, notifications, and roots**

A developer who already knows the fundamentals of the Model Context Protocol (MCP) may want to see how sampling, notifications, and roots work, with an interactive walkthrough of every protocol flow. Claude Academy offers a course built for that step beyond the basics, and its title is "Model Context Protocol: Advanced topics".